**I named a specific model for one teammate in my Claude Code agent team, and it ended up on the same model as the lead. Why?**

One cause is an `availableModels` allowlist that blocks the model you named. In experimental agent teams, Claude Code falls back to the lead session's model in three blocked cases:

- The value isn't a family alias such as `opus`.
- It's a family alias on a provider with provider-specific model IDs, where same-family substitution doesn't operate.
- The allowlist permits no version of that family.

Before using the lead's model, Claude Code tries `CLAUDE_CODE_SUBAGENT_MODEL` if you set it, applying the same allowlist rules. A blocked alias on the Anthropic API or Claude Platform on AWS otherwise gets the newest permitted version of its family.